**Server values file: store backends and memory**

The `server` block of the server values file turns on the Files API (preview) for self-hosted Claude Managed Agents on Kubernetes. Name the store under `config.files.store`, add 1 GiB of memory, and apply the change. The memory figures below start from the chart's defaults:

```yaml
server:
  resources:
    requests: {memory: 2560Mi}
    limits: {memory: 7Gi}
  config:
    files:
      store: {backend: s3, s3: {bucket: <bucket>, region: <region>}}
```

Other clouds use a different `store` value:

* Google Cloud Storage: `{backend: gcs, gcs: {bucket: <bucket>}}`
* Azure Blob Storage: `{backend: azure, azure: {account: <account>, container: <container>}}`